**When a Claude message thread replays on every turn**

A full resend of the conversation on each turn is what the SDK message thread helper does by default with a conversation the API can't store. Message threads are a beta Messages API feature that holds conversations server-side briefly. The sign of an unstorable conversation is a second `thread_not_found`, returned by the continue request that directly follows a replay. To drop the `thread` field from that turn onward, create the helper with `continue_unthreaded`, shown here for Python `anthropic` 2.2.0 or later:

```python
thread = client.beta.messages.thread(
    model="claude-opus-5-6",
    max_tokens=16000,
    unsupported_request_behavior="continue_unthreaded",
)
```